An access token for flagged messages is the credential that the Claude Compliance API requires for reading a flagged message; send it instead of an API key. Platform credentials play a similar role elsewhere. On Claude Models on Google Cloud (Anthropic managed) and on Claude Platform on AWS, Compliance API requests use the platform's credentials in place of a key. Check for these cases when a request returns the bare 404 `Not found`, the response to a request lacking an accepted credential.